**What's the procedure for updating my self-hosted runners before I create an Agent Proxy key, and will people's sessions survive it?**

Sessions on a runner are interrupted when you replace or stop that runner, and unpushed work can be lost.

The update is required before you issue a self-hosted environment's first key for the self-hosted Agent Proxy (public beta). All of the environment's runners must reach Claude Code v2.1.352 or later, even those that won't use the proxy. Work in this order:

1. Prepare your runners for the update.
2. Update Claude Code.
3. Replace each running runner. For an on-demand runner, stop it.

Don't skip the third step. Once the environment has a key, a runner that started with an outdated Claude Code can fail sessions with `Required update to continue`.